A Claude Approvals policy file changes when Claude Code Review runs in the repository that contains it. Normally the repository's **Review runs** setting decides how many reviews a pull request gets. With the policy file present, reviews can start that the setting wouldn't have started, and automatic reviews can stop. The number of reviews in that repository can therefore differ from what **Review runs** alone suggests.